A computational biologist wants to see the route through a course before she starts it. The Claude Academy course AI Fluency for Scientists (beta) has six sections. "Lay the groundwork" produces a plan for collaborating with AI and rules for what data she is comfortable sharing. "Give AI the context and goals it needs" follows. "Build good habits for working with AI" teaches seven habits that apply to any AI tool. "Learn to work agentically" covers handing over whole workflows. "Find the edge of Claude's evolving capabilities" explores how far AI can go today. The last, "Set benchmarks for the progress that matters to you," has her create her own way to measure new models against her work.